**Fastest way to start browser use in Python**

*Weekend project, Python. What's the least plumbing needed to get Claude driving a browser?*

Use the browser toolset class in the Python SDK, which is in beta; the TypeScript SDK has one too. The SDK runs the loop and the checks you configure. You supply a driver, the code that controls the browser, either by starting from a partner's driver or by writing your own.

For a look at how a driver is built, read the minimal Python and TypeScript example in the `browser-toolset` directory of the `anthropics/claude-quickstarts` repository on GitHub. It controls Chromium through the Chrome DevTools Protocol. Treat it as reading material, because it isn't production code.